A Gmail attachment download in Claude Desktop (19.56994.0 or later, on third-party inference) can be governed by two rules at once, and the stricter one wins. A permissive rule on the download tool therefore cannot loosen a tighter rule on the other tool. The two rules belong to the administrator's `toolPolicy` for Google's Gmail MCP server: the one for `get_message`, which always extends to downloads, and the one for `download_gmail_attachment`, when it exists.